**Sending version, beta and workspace values when fetching a session**

A request that reads a Managed Agents session from the Claude API can carry a version string, a list of beta values and a workspace ID, all as headers. The version goes in `anthropic-version` (string), the betas go in `anthropic-beta` (array of AnthropicBeta), and the workspace goes in `anthropic-workspace-id` (string). All three are listed as optional for the beta Get Session endpoint, `GET /v1/sessions/{session_id}`.